**What happens if the hiring manager's notes are incomplete? How would I spot the holes in a plan made with Claude's /first-week-plan skill?**

The example `/first-week-plan` skill in Claude Academy's HR tutorial, a saved set of instructions for drafting a new hire's first week, has three instructions aimed at this. It marks every item that still needs confirming, it cites the files it drew on, and it closes the plan with a list of its assumptions. Use them when reviewing: open each cited file to check that dates, names, and systems match, read the assumptions to see where context was missing, and take the "to confirm" items to the hiring manager. If something is wrong, tell Claude in that chat and ask for a correction.